monday vibe is the app builder in monday, the AI workspace listed in the Claude Marketplace. It takes a customer's ideas and turns them into live, working apps that run on that customer's data. The marketplace listing makes a claim about scope and speed as well, introducing monday vibe with the words "Build any business app in minutes."